Seeing how close a Claude Enterprise member is to their cap takes two numbers, both in minor units of the billing currency: the effective limit, `amount`, and the usage credits accrued so far this period, `period_to_date_spend`. An `amount` of `"0"` shows usage credits disabled, and `null` shows no limit. These arrive in one row with `scope` (type `"user"`), `currency`, `period`, `source` and `spend_limit_id`. The row is computed, lacks an `id`, and cannot be addressed by itself. In the Claude Enterprise Admin API, a public beta for Enterprise plans with usage credits enabled, it is the SpendSummary object.